Helping security analysts use Claude to build on their skills, begin investigations with more context, and keep their attention on decisions that need their expertise was the announced aim of an Anthropic webinar. Anthropic scheduled that session for January 27, 2027, under the title "Best Practices for Government: Cyber Defense and Incident Response with Claude."